The writing-hookify-rules skill, part of the hookify plugin in the GitHub repository anthropics/claude-plugins-official, explains how to escape characters in a rule's regex pattern. Most characters match themselves, so `rm` matches "rm". A few have special meanings and need a backslash before they match literally:

```
.      (any character)  →  \.      (literal dot)
( )                     →  \( \)   (literal parentheses)
[ ]                     →  \[ \]   (literal brackets)
```

Patterns in hookify rules use Python regex syntax.